A garden-center chatbot embeds a bulky, photo-rich plant encyclopedia in every request, and the payload creeps toward the 128 MB cap of the first-party Claude API. With Claude Platform's PDF support, a large document can instead be uploaded through the Files API and referenced in the `document` block by its `file_id`, the identifier of the stored file. The request then carries a reference rather than the file's bytes, so the payload stays small. The upload in the Anthropic Python SDK:

```python
client = anthropic.Anthropic()
with open("/path/to/encyclopedia.pdf", "rb") as f:
    file_upload = client.files.upload(file=("encyclopedia.pdf", f, "application/pdf"))
```

A small payload does not promise success. Requests with large PDFs can still fail before the page limit, even through the Files API; splitting the document into sections is the remedy to try. The platform must also support `file_id` sources.